**One-line test for "keep going or stop" with Resumable Messages?**

*Python, parsed JSON from the Claude API. What's the condition?*

Compare `stop_details.resumption.type` with `available`. When they match, you can resume, and the `token` sits in that same object:

```python
resumption = response["stop_details"].get("resumption") or {}
if resumption.get("type") == "available":
    token = resumption["token"]
```

Write the test as a positive match on `available`. Resumable Messages (beta) has two other types today: `unavailable`, and `available_on_other_model`, which appears at a refusal. New types can be added, so code that only rules out the known negative values could mistake an unfamiliar type for a resumable one. An exact comparison also keeps `available_on_other_model` from passing, which a prefix match on "available" would allow. With no `available` token, look at `stop_reason` next.